**`ListAccountCost` and `ListAccountUsage`: scope and CloudTrail class**

`ListAccountCost` and `ListAccountUsage` authorize the Usage and Cost Analytics API on Claude Platform on AWS.

```text
ListAccountCost    GET /v1/organizations/analytics/cost
ListAccountUsage   GET /v1/organizations/analytics/usage
```

Both are account-scoped, which means a workspace ARN has no effect on them and the statement must use `Resource: "*"`. CloudTrail, which sorts actions into Data events and Management events, classifies these two as Data events even though their scope is the account.